A developer building a contract review service sends Claude the same long clause library with every request, followed by a different contract each time. She wants the library reused from cache and wants to decide herself where the cached part stops.

Explicit cache breakpoints fit this case. Prompt caching on Claude Platform reuses a cached prompt prefix from a recent request, which reduces processing time and cost. With explicit breakpoints, she places `cache_control` on individual content blocks, here the block holding the clause library, and so chooses exactly what is cached.

The alternative is automatic caching, which uses one top-level `cache_control` field. In that mode the breakpoint lands on the last cacheable block and moves forward as the conversation grows. Because she wants to pick the position, the block-level form is the one to use.